Before writing his own tracing layer for tool calls, Hamid, an engineer on an internal assistant, wants to read working code from projects that have already solved the problem for the Model Context Protocol (MCP).

MCP proposal SEP-414 (created 2025-04-25), which documents carrying OpenTelemetry trace context in the `_meta` field, lists existing implementations of the pattern. Two come from MCP's SDKs: the C# SDK instrumentation and the Python SDK instrumentation. OpenInference MCP instrumentation appears twice, once for Python and once for TypeScript. The list also names Envoy AI Gateway, Logfire and ToolHive.

Hamid can choose by language. For Python there are the Python SDK and OpenInference instrumentations, for TypeScript the OpenInference package, and for C# the SDK's own instrumentation. The keys to look for in the code are `traceparent`, `tracestate` and `baggage`.